A fantasy-football companion hands trade analysis to one Claude model and quick stat lookups to another within a single chat. Each has its own prompt and tool list, both frozen, yet requests fail at some handoffs.

Keeping each model's last `system` and `tools` is correct for running chats under preserved thinking. The switch alone never fails the prefix check, which tests whether the conversation before a replayed `thinking` block is unchanged. The failure comes where one model can read the other's blocks and so runs that check on them, under a different `system` or `tools`.

The remedy depends on the thinking setting. With `adaptive` thinking, send `prefix_mismatch_behavior` as `"drop_block"` on the requests of the model that runs the check. Without it, move both models to one shared `system` and `tools` and delete all earlier thinking once.